**Q: What type describes a tool for the Claude C# tool runner, and how does my code read the arguments Claude sends?**

Use `BetaRunnableTool`. The tool runner is the SDK's beta helper that runs tools when Claude calls them, and each tool you give it has three parts. `Name` identifies the tool. `Definition` is a `BetaTool` carrying `Name`, `Description`, and an `InputSchema` made of `Properties` and `Required`. `Run` is an async delegate taking `toolUse` and `cancellationToken`, and the arguments arrive in `toolUse.Input`.

```csharp
var getWeatherTool = new BetaRunnableTool
{
    Name = "get_weather",
    Definition = new BetaTool
    {
        Name = "get_weather",
        Description = "Get the current weather in a given location.",
        InputSchema = new InputSchema
        {
            Properties = new Dictionary<string, JsonElement>
            {
                ["location"] = JsonSerializer.SerializeToElement(new { type = "string" }),
            },
            Required = ["location"],
        },
    },
    Run = async (toolUse, cancellationToken) =>
        await CallExternalWeatherService(
            toolUse.Input["location"].GetString()!,
            cancellationToken
        ),
};
```

Here `CallExternalWeatherService` is your own function.